Keeping slide transitions in a downloaded copy of a Claude Slides deck depends on the format you pick. A PowerPoint download drops them. A file that opens in a browser and plays like Present, Claude's full-screen presentation mode, preserves them. To get that file, use Download on the deck and select the format labeled Web page (.html).